Don't close the incident just because writes succeed again. On a customer-owned Amazon S3 bucket in the Enterprise Frontier Safeguards (EFS) beta, Sealed Safety Data may be lost despite a completed fix, which is a reason to make the fix quickly. If Anthropic couldn't write for more than about an hour, your Anthropic account team should have heard from you immediately, and they need a second message now that the bucket works. What follows the restoration is a recovery that Anthropic runs, and it may not succeed.